Use structured outputs wherever the Claude API makes them available for JSON answers from Claude Sonnet 5.5. The feature returns response text consisting of JSON that matches the schema you supply, leaving nothing to extract. Without it, the fallback is to request JSON in the prompt. Claude Sonnet 5.5 then often writes its working first and the JSON last, and a parser expecting the entire response to be JSON fails, even though the JSON usually contains the right answer.